Tomás has been asking each developer to paste a few environment variables into their shell profile: one to stop background tasks, one to set the longest time a shell command may run. Half the team forgot. He also can't tell which machine sent which record in his monitoring data.

The `env` block of the JSON on the Enterprise Admin Console's **Claude Code** page sets these centrally. Claude Code applies variables that turn off a feature or telemetry to Anthropic, such as `DISABLE_TELEMETRY` and `CLAUDE_CODE_DISABLE_BACKGROUND_TASKS`, when the value is `1` or `true`. Timeouts and size limits, such as `BASH_MAX_TIMEOUT_MS`, take a whole number.

For the monitoring problem, `OTEL_RESOURCE_INCLUDE_HOST` adds the computer's name to OpenTelemetry data. It accepts `1` or `true`, and `0` or `false`. The export itself is turned on through **OTLP endpoint** on the **Telemetry & updates** page.